`getStatelessPricing` is a TRES Finance GraphQL query, used by the tres-cost-basis skill in the TRES Finance plugin for Claude Code, that prices a single asset at a specific time. It takes `platform` (e.g. "ETHEREUM"), `assetIdentifier` (such as a contract address), `currencies` and an optional `timestamp`. It returns `prices`, `assetClassId` and `symbol`, where `prices` is a JSON object keyed by lowercase currency, like `{"usd": 0.015}`.

```graphql
query GetStatelessPricing(
  $platform: Platform!,
  $assetIdentifier: String!,
  $currencies: [Currency]!,
  $timestamp: DateTime
) {
  getStatelessPricing(
    platform: $platform,
    assetIdentifier: $assetIdentifier,
    currencies: $currencies,
    timestamp: $timestamp
  ) {
    prices
    assetClassId
    symbol
  }
}
```